Skill and plugin security scanning is not available while a Claude Enterprise organization has the HIPAA configuration applied. The HIPAA configuration is the organization setting that brings Claude Code (local mode) and Cowork (local mode), meaning sessions on a member's own computer, under Anthropic's Business Associate Agreement (BAA). Because the scanning doesn't run, the organization should review every skill and every plugin before providing it to members.